A startup selling a market-research tool wants token usage split by model, but its metering stores only one input count and one output count per request. That hides any model that tried first and declined.

Under server-side fallback, a Claude API beta (header `server-side-fallback-2026-07-01`) that retries refusals on another model, `usage.iterations` gives the breakdown. Each entry carries `type`, `model`, `input_tokens`, `output_tokens`, `cache_read_input_tokens` and `cache_creation_input_tokens`:

```json
{
  "type": "message",
  "model": "claude-fable-5",
  "input_tokens": 535,
  "output_tokens": 0,
  "cache_read_input_tokens": 0,
  "cache_creation_input_tokens": 0
}
```

The metering code can group entries by `model` to see what each one used. It shouldn't equate entries with attempts, because an attempt that runs server tools produces more than one entry. For a research tool that uses server tools, three entries don't necessarily mean three models.